A startup's only infrastructure person, Tomás, wants his remote teammates to sign in from anywhere, so he looks for a switch that puts the company's Claude Gateway on the open internet. He is deploying it with the Terraform module for Cloud Run in the anthropics/claude-code repository (`examples/gateway/gcp/terraform`).

No such switch exists. The module has no public-ingress option, and the reason lies with the client: Claude Code's `/login` command rejects gateway hosts that resolve to public addresses. A gateway exposed to the internet would therefore be unable to serve Claude Code users at all.

What Tomás gets is the default, `ingress = "INGRESS_TRAFFIC_INTERNAL_ONLY"`, which leaves the service without a public URL. His teammates must reach it from inside the VPC or through private-access networking set up outside the module.